An employee writes to Amara at the help desk: she holds two access roles in the company's Claude organization, only one of them covers the integration she needs, and she wonders whether the other role blocks her.

The beta Claude organization API sets out the rule for connectors. RBAC Roles limit only members whose organization role is `managed`. Such a member can use a connector when any RBAC Role they hold grants it. If the employee is `managed`, the one role that grants the connector is enough, and the second role doesn't cancel it. If her organization role is something other than `managed`, RBAC Roles don't limit her.

A grant does not settle everything, though. The connector's `enabled` switch and its `tool_policies` still apply, so Amara checks the employee's organization role, her RBAC Roles' grants, and those two connector settings before replying.